How a prospect list was built is disclosed at the end of its chat summary, in these lines:

```
Built from <n> of your customers. Profile: <one line>.
Sourced via <Apollo | web research>. <count> companies met the bar; <n> more
were found and cut for weak fit.
```

They sit under the heading "About this list". At the top, the same summary gives the company count and a single sentence on what the customer profile turned out to be. Both parts come from the output template of lead-finder, a skill in Anthropic's Small Business plugin.